**A `401` or `403` from a sign-in server on another origin**

Suppose a managed MCP server's sign-in runs on a different scheme, host or port than the entry's `url`, and that origin answers Claude Desktop with `401` or `403`. `main.log` then lists the headers that the app withheld. Either sign-in has to move to the MCP server's own origin, or the other origin has to accept the requests without those headers. The cause is a rule in Claude Desktop 18.35363.0 or later: even a server named in `oauth` receives neither the entry's `headers` nor its `headersHelper` output unless it shares the origin of `url`.